**Q: Could someone share a minimal prompt template for having Claude convert questions to SQL? I keep overthinking the wording and just want a starting point.**

Start from the basic prompt in the Claude Cookbook guide "Text to SQL with Claude" (September 23, 2024). Its Python function `generate_prompt(schema, query)` opens with a one-line role statement, puts the database schema in `<schema>` tags and the user's question in `<query>` tags, and closes by asking for only the SQL inside `<sql>` tags:

```python
def generate_prompt(schema, query):
    return f"""
    You are an AI assistant that converts natural language queries into SQL.
    Given the following SQL database schema:

    <schema>
    {schema}
    </schema>

    Convert the following natural language query into SQL:
    <query>
    {query}
    </query>

    Provide only the SQL query in your response, enclosed within <sql> tags.
    """
```

Here `schema` is a text listing of tables and columns. The guide sends the result to `claude-sonnet-5-5` through the Claude API.